# Runbook: sessions stall on a Claude Code self-hosted runner

Use this runbook when sessions in a self-hosted environment wait or misbehave after an upgrade to Claude Code 2.1.348 (December 15, 2026).

**Step 1. Open the environment's admin details in Claude Code on the web.** The release improved them to point out two states: sessions queued with no runner connected, and sessions waiting to retry after a failed start.

**Step 2. Read the orchestrator metrics.** New metrics arrived in the same release. They show when every `spawn-runner` hook slot is busy, and they show failures that could not be reported to Anthropic.

**Step 3. If git reads misbehave, inspect your `git` wrapper.** This step applies only where you supply your own wrapper. A breaking change altered what git reads without workspace trust require from it. The wrapper has to let `--exec-path`, `rev-parse` and `config` through, and it has to hand on `PATH` along with the `GIT_*` variables.

**Step 4. If nested model access has disappeared, check how the runner is managed.** Another breaking change made `--nested-model-access` work as it did in 2.1.346. With server-managed settings, or with Anthropic-managed git, there is no nested model access.

| Finding | Where it shows |
|---|---|
| Queued, no runner connected | Admin details |
| Waiting to retry after a failed start | Admin details |
| All `spawn-runner` slots busy | Orchestrator metrics |
| Failure not reported to Anthropic | Orchestrator metrics |